Anthropic's internal research, as cited in its 2026 Agentic Coding Trends Report, found that about 27% of AI-assisted work consisted of tasks that wouldn't have been done otherwise. The report gives three kinds of example: scaling projects, building nice-to-have tools like interactive dashboards, and exploratory work that wouldn't be cost-effective if done manually. The figure appears in the discussion of Trend 6.